The Formative Check closes every grades 9–12 science lesson built by Anthropic's `k12-lesson-plan-creation` skill. Students go back to the opening quick-write, the initial explanation they wrote during the Launch Phenomenon phase, and assess it themselves with three questions: "What in your original explanation was correct? What was incomplete or wrong? What specific evidence revised your thinking?" It is the sixth and last phase of the lesson.